A second batch gives refused Claude requests another try on a different model. In Python, each refused result becomes a fresh request with the same `custom_id` and the same prompt, aimed at another model such as `claude-opus-4-8`. Below, `refused` holds the entries with stop reason `refusal` and `prompts` holds the saved prompts by ID. The list is sent only when it has items, and the Anthropic SDK call that returns the new Message Batch and its `id` is `client.messages.batches.create`.

```python
retries = [
    {
        "custom_id": entry.custom_id,
        "params": {
            "model": "claude-opus-4-8",
            "max_tokens": 1024,
            "messages": [{"role": "user", "content": prompts[entry.custom_id]}],
        },
    }
    for entry in refused
]
if retries:
    batch = client.messages.batches.create(requests=retries)
```